**scan-plugins: choosing and fetching targets**

The scan-plugins GitHub Action (anthropics/claude-plugins-community) begins by determining its targets: the external marketplace entries that changed versus `base-ref`, or every external entry when `scan-all-external: true` is set. For each target it fetches the pinned SHA into an isolated temp dir, applying the same SSRF allowlist, quoting and `--` discipline as its companion action validate-plugins. Nothing is checked out for the review. The plugin's files are read from git objects instead.